**How do I get Claude Haiku 5.5 to answer in a line or two for SMS notifications?**

*Each reply goes out as a text message, and what I'm getting back is closer to an email.*

Put the length you want into the prompt. Anthropic's advice for anyone who prefers shorter responses from Claude is prompt engineering, which means wording your instructions so that they steer the model toward a target length. For a text-message product, you could try an instruction like this:

```
Reply in one or two short sentences. The answer will be sent as an SMS.
```

Run it against sample inputs with Claude Haiku 5.5 and adjust the wording until the replies fit. The Claude Console at https://platform.claude.com/ lets you do that testing in a browser.